Reports come up in two of the ready-made Agent Skills from Anthropic, so the output format decides which one applies. A report with charts, like any spreadsheet creation or data analysis job, belongs to the Excel Skill, `xlsx`. A formatted PDF report or document comes from `pdf`. For slides, whether building a presentation, editing it or analyzing what it contains, the PowerPoint Skill is `pptx`. Writing a Word file, revising its content or formatting its text falls to `docx`. All four are available on claude.ai, the Claude API (with the code execution tool) and some cloud platforms, but not in Claude Code.